**Does `client.files.download()` in Claude's TypeScript SDK hand back a Buffer, a string, or something else?**

Something else: a response object. When you download from the Files API, the awaited value isn't the raw bytes. The file content takes a second step, `await response.arrayBuffer()`, which reads it from that response.

```typescript
import Anthropic from "@anthropic-ai/sdk";

const client = new Anthropic();

const response = await client.files.download("file_011CNha8iCJcU1wXNR6q4V8w");
const bytes = await response.arrayBuffer();
```

There are two awaits, one for the response and one for the content. If you want a Node.js Buffer, wrap the result with `Buffer.from(bytes)`. The method needs `@anthropic-ai/sdk` 0.119.0 or later and no beta header. The Files API is unavailable on Amazon Bedrock and Google Vertex AI.